After some digging, a mobile developer named Andre discovers that `~/.bashrc` on his Linux laptop is a folder. That explains why `claude doctor` freezes on his Claude Code build, which predates v2.1.214. His instinct is to run `claude update`, but that freezes as well.

Two fixes are available. He can move the directory aside, so that neither command meets a directory when it scans shell configuration files for an outdated `claude` alias. Or he can update Claude Code to v2.1.214 or later, since the hang affected only earlier versions.

For the second route, `claude update` is no help, because it hangs on the affected versions. Rerunning the install script performs the update instead. On macOS or Linux the command is:

```bash
curl -fsSL https://claude.ai/install.sh | bash
```

Afterward, `claude --version` shows which version was installed.